**A teammate triggered a run by hand while our deployment was paused. Shouldn't that have been blocked?**

**Answer:** That is expected. Pausing a deployment in Claude Managed Agents (beta) prevents new scheduled runs and nothing else; manual runs are still permitted. Archiving the deployment is the stronger move for the schedule, since it ends the schedule permanently.

Neither action touches a session that is already running. The same goes for archiving the agent itself: its live sessions carry on. If your teammate's run needs to end, act on that session directly by sending `user.interrupt`, then wait for it to go `idle` before you archive or delete it.